A claims operations lead at an insurer was browsing the latency cookbook in the anthropics/claude-cookbooks GitHub repository and wanted to know what kind of work its measurements came from, and whether real customer files were involved.

The workload is the `desk_agent` package in `latency_optimization/desk_agent`, the eval behind that cookbook. It models a desk assistant for auto claims at Acme Insurance, a made-up insurer. Every person, shop, claim and policy in the data is invented, and any likeness to a real one is a coincidence.

Each attempt has the same shape. An adjuster hands the assistant one task about one claim. The assistant follows a long policy manual placed in its system prompt, looks things up with tools, and finishes by calling the task's recorder tool, the tool through which it submits its answer.